**How do I turn on computer use in the Claude API? Which beta header do I send?**

You don't send one for the current toolset. Computer use, the feature that gives Claude screenshot, mouse and keyboard control of a desktop, is enabled by a single entry in the `tools` array of a Messages API request:

```json
{"type": "computer_toolset_20260801"}
```

That one entry exposes 17 member tools to Claude, including `screenshot`, `left_click`, `type` and `zoom`. Beta headers belong to earlier versions: Claude Opus 4.7, Claude Opus 4.6, Claude Sonnet 4.6 and Claude Opus 4.5 support computer use only through `computer_20251124`, which does require a beta header. With a model that accepts the toolset, such as `claude-opus-5-6`, an ordinary Messages API call with the entry above is enough.